Tomasz handles the browser side of a mail assistant for a property manager. Right now he scans the assistant's replies for phrases like "I could send" and draws a button wherever he finds one, which breaks whenever the wording changes.

The email-agent demo in Anthropic's claude-agent-sdk-demos repository gives the client a dedicated message instead. Under its Actions Specification (v2), the server sends action instances over WebSocket. An action instance is a one-click operation that the chat agent has prepared with its parameters. The server-to-client message has this TypeScript shape:

```typescript
{
  type: "action_instances",
  actions: ActionInstance[],
  sessionId: string
}
```

Tomasz's code would listen for `type: "action_instances"` and render each item in `actions` as an interactive button, using the instance's `label` as the button text.